**Pull request description: regenerate the capture set for the preserved-thinking test**

*Why.* We are checking whether our data-analysis agent edits earlier turns. On Claude API models with preserved thinking, such an edit invalidates the thinking blocks after it. The old captures cannot answer the question. They came from a model without preserved thinking, whose blocks hold no conversation record for the API to verify, so a replay could never show a prefix break.

*Changes.*

- The capture job now runs on our target model, Claude Fable 5.2.
- Scripted prompts are multi-step analysis tasks that need reasoning.
- The capture job raises effort so that assistant turns hold thinking:

```json
{
  "output_config": { "effort": "max" }
}
```

Either of the last two changes is a valid way to get thinking into a capture. They belong only to captures made to test the harness. The `system` prompt, `tools`, history handling and all other request content stay as production sends them.

*How to verify.* Run the replay script in dry-run mode, which validates the capture, prints the plan and sends nothing:

```text
python3 shared/preserved-thinking-migration/drop_block_probe.py captures/ --dry-run
```

It prints the number of thinking blocks it will replay, which is our count of `thinking` blocks in the captured assistant turns. Please also read the model ids that the script prints and confirm that every capture comes from Claude Fable 5.2.

*Not included.* The paid replay, which needs `--yes` and an approved cost estimate.